**My test sends one request with prompt caching off and one with it on. Caching came out pricier. Is it oversold for the Claude API?**

Your test only ever saw a cold cache. The first cached request has to write the cache, and those writes bill at 1.25x, so a measurement made up mostly of writes will show a free win as a regression. Change the procedure in two ways. Send the sample requests sequentially, one after another, so later requests can read what the first one wrote. Then leave the first request out and measure from the second onward, when the cache is warm. That figure is the one on which to keep or revert the caching diff.